**`session.error` at tool initialization: no retry, back to `idle`**

`session.error` can report a `web_search` or `web_fetch` setting that passed API validation earlier. A Claude Managed Agents (beta) session re-examines the configuration when it first initializes the tool, and a setting that has since become invalid triggers the event. No automatic retry follows, and the session goes back to `idle`. To carry on, correct the setting by updating the session's tools and then send a new `user.message`. Update the agent too, so that later sessions begin with the fix.